**Values in gateway-provided MCP servers are readable by clients**

Anything a Claude apps gateway substitutes into an MCP server definition reaches matching Claude Code clients as a literal value they can read. Keeping the value in an environment variable on the gateway doesn't hide it from them. Substitution happens at boot, from the gateway's environment and ahead of entry validation, whenever a policy's `managedMcpServers` entry in `gateway.yaml` contains a `${VAR}` reference resolved by secret expansion.